Nadia, a product manager, has piled up many artifacts in Claude Code and can't recall the title of the dashboard she viewed yesterday. She also needs a mock-up chart with placeholder numbers, and she worries that a screenshot of it will be taken for real results.

Claude Code 2.1.336 (December 3, 2026) helped with both. It added the time the user last opened each artifact to the Artifact tool's list, so Claude can find what was opened recently. Nadia can ask for "the dashboard I opened yesterday" instead of hunting for its name.

The release also updated the bundled dataviz skill to mark charts drawn from made-up values as simulated on the chart itself. Because the mark is part of the chart, her mock-up carries it. The same skill update keeps a bar's end label to one number.